**Multiagent session versus a single-threaded loop (Claude Managed Agents, beta)**

A multiagent session spreads work across a coordinator agent and the subagents it delegates to, where a single-threaded loop has one agent do everything in sequence. Claude Managed Agents favors the multiagent form in two cases. The first is work that divides into independent pieces: several sources to research, many files or records to process, or any "look into N things, then summarize" request. The second is a piece whose reading would fill the agent's context. An agent that answers one question at a time should not gain extra solvers or checkers this way.